**Paging through Zoom REST API results**

A developer who needs to read Zoom REST API results page by page has two options named in the Zoom plugin for Claude: the legacy `page_number`, which is being phased out according to the plugin, and a token-based approach. The plugin's Quick Reference recommends the token, `next_page_token`, and sends readers to `troubleshooting/common-issues.md` for more. That Quick Reference belongs to the `build-zoom-rest-api-app` skill, part of the partner-built Zoom plugin in anthropics/knowledge-work-plugins.